**What's the difference between "Temporary DNS failure" and "Invalid address" in Claude API span delivery? Both sound like DNS to me.**

Both concern the hostname of the endpoint that the Claude API sends OpenTelemetry spans to, but the likely causes differ.

"Temporary DNS failure" means that the lookup itself didn't succeed, for example because the hostname's DNS server answered with an error. "Invalid address" likely means that the hostname doesn't exist, or that it doesn't resolve to a public IP address. A typo in the host, or a name that points at a private address, would fit that second error.

The API retries later after either one, a limited number of times. If every delivery fails for 24 hours, it disables the destination.